**Q: A friend told me Anthropic Interviewer data never leaves Anthropic. Is that right?**

No. For sessions completed on or after March 23, 2026, Anthropic may share Study Participation Data with select third parties, for example external researchers or journalists. Study Participation Data is the collective term for your interview responses, associated survey or study metadata, associated account data, and participation metadata such as timestamps and session identifiers. Anthropic gives two purposes for this sharing: supporting open research and informing public understanding of the issues studied. The sharing is consistent with the choices you make during a session, where applicable. Anthropic Interviewer is the research survey tool that runs on Claude Free, Pro and Max.